**New here. Do I need a special command to make Claude look at my email or calendar? And how would I know where its answer came from?**

No command is needed. With the Google Workspace connectors connected, ask Claude an ordinary question that requires your Gmail, Google Calendar, or Google Drive. Claude automatically detects which tools the question calls for and uses them to respond.

To show where the answer came from, the response includes citations that identify the emails, calendar events, or documents Claude used as sources, with links to the originals when those are available. You can ask follow-up questions to dig deeper into any of the cited items.